**`disableRemoteControl` in Claude Code**

`disableRemoteControl` is a Boolean Claude Code setting that switches off the Remote Control feature. Its default is `false`. Once it is `true`, Claude Code refuses four entry points: the `claude remote-control` command, the `--remote-control` flag, auto-start, and the in-session toggle. The key is valid in user, project, local, and managed settings files. Managed settings, the ones an organization deploys, are the place for per-device MDM enforcement.

```json
{
  "disableRemoteControl": true
}
```